Raising effort to `xhigh` or `max` on Claude Sonnet 5.5 can turn a working Claude API request into a 400, as can switching that request to a different model. This happens when the request carries the thinking-off value that is restricted to Claude Sonnet 5.5 with effort no higher than `high`. Outside those limits the request should contain no `thinking` parameter. The restricted value is this one:

```json
{"thinking": {"type": "between_tools"}}
```